**I assumed the Claude API rejects out-of-range arguments before a browser use tool call reaches me. Can I skip validating click coordinates?**

No, validate them yourself. For members of the `browser_toolset_20260801` toolset, input bounds and output conventions are stated to Claude, but the API doesn't enforce them. Your executor, the code that runs each call against your browser, must validate inputs and apply the conventions.

Coordinates are a clear example. They are viewport pixels, measured from the top left of the rendered page in the pixel space of a full-viewport `screenshot`. Before dispatching a `left_click` on a coordinate target, check its `x` and `y` against your viewport. Apply the same care to every other member's bounds, and to the output conventions when you build results.